"Building verification loops in Claude Code with skills," Delba de Oliveira's July 22, 2026 article, says when to write a custom verification loop, a process in which Claude checks and attempts to fix its work. On an existing project, the time has come when you keep making the same small corrections every time Claude implements a new feature. The first step is to write down everything you do each time. On a new project, write the best-practices version in plain English, the way you'd hand it to a new teammate on day one.